# Steering Claude Sonnet 5.6 with words instead of request fields

Older Messages API code often controlled a model through request fields. Claude Sonnet 5.6 answers three of those controls with a 400 error.

**Sampling parameters.** The presence of `temperature`, `top_p`, or `top_k` in the request body is enough to fail, even when the value equals the default. Code coming from Claude Sonnet 4.6, Sonnet 4.5, Sonnet 4, or Haiku 4.5 deletes them and guides the model through the prompt. API versions earlier than `2026-10-21` are more lenient: they reject only a non-default value, or `temperature` sent together with `top_p`.

**Forced tool use.** A `tool_choice` (`toolChoice` in Java and PHP, `ToolChoice` in C# and Go) of type `any` or `tool` forces a tool call. Claude Sonnet 5.6 refuses both types, on the token counting endpoint too:

```text
tool_choice: type "tool" and "any" are not supported for this model.
```

This breaks code from Claude Sonnet 5, Sonnet 4.6, Sonnet 4.5, Sonnet 4, Haiku 5.5, and Haiku 4.5.

**Prefill.** A prefill is a last assistant turn that the developer writes for the model to continue. Migrations from Claude Sonnet 4.5, Sonnet 4, or Haiku 4.5 meet this message:

```text
This model does not support assistant message prefill. The conversation must end with a user message.
```

Several jobs that prefills did now belong to the user turn. Context reminders go there. Clear instructions in the user message are usually enough against unwanted refusals. An interrupted answer resumes through a user message such as "Your previous response was interrupted and ended with `[previous_response]`. Continue from where you left off."